Implementing caching offers two possible gains for a customer support chatbot built with Claude: better response times and fewer unnecessary API calls. It belongs in the HTTP service that wraps the chatbot code, such as one made with Flask or FastAPI. Caching is an optional trait of that service, alongside Server-Sent Events (SSE) for real-time streaming and context retention for returning users.